**Q: My plot of total counts against genes per cell shows a tight upward trend. That's what healthy single-cell data should look like, isn't it?**

Yes, that is the expected pattern. Anthropic's bio-research plugin includes the single-cell-rna-qc skill, whose scverse QC guidelines say a counts-vs-genes scatter plot should show strong positive correlation, with R² > 0.8 being typical. Points that deviate from the trend may be outliers. The guidelines describe this plot as colored by MT%, the percentage of a cell's counts from mitochondrial genes, and they note that cells with high MT% often cluster at low counts and low genes.